# Worked example: repairing a Claude Code launch script

A developer wrote a script that starts Remote Control, calls a custom command named `/summarize`, and runs Ultrareview:

```bash
claude remote-control --no-sandbox
cat notes.txt | claude -p "/summarize"
claude ultrareview
```

**Line 1** stops with `--no-sandbox is not supported by claude remote-control`. Switching to `--sandbox` wouldn't work either, because `claude remote-control` supports neither flag. The developer deletes it.

Moving options in front of the subcommand is not a dependable workaround. Claude Code can answer with `` `<flag>` before `remote-control` is not carried over to the sessions Remote Control starts ``, which says the named flag never reaches those sessions.

The developer also plans to add a settings file, which brings two more possible failures. At launch, Claude Code can print `Remote Control did not start, because sessions would skip part or all of the --settings file`. Later, if something rewrites the file, a session can fail with `The settings file <file> has changed since Remote Control started, so this session did not start`.

**Line 2** reports that the command `didn't run a shell command that reads piped text`. The remedy is to drop the pipe and type only trusted arguments after the command name, in the form `claude -p "/<name> <arguments>"`.

**Line 3** prints `Ultrareview could not launch`, followed by a colon and a reason. Here the reason concerns the plan. Plan reasons, like sign-in and provider reasons, relate to the Ultrareview requirements, so the developer checks those and leaves the line unchanged.

The revised script:

```bash
claude remote-control
claude -p "/summarize notes.txt"
claude ultrareview
```